**When to name a model by its inference profile ID**

Claude Code on Amazon Bedrock sometimes needs the model given as an inference profile ID, the kind of identifier returned by `aws bedrock list-inference-profiles --region your-region`. Inference profiles are also an option for cross-region access. The error that tells you to switch your model setting to such an ID reads "on-demand throughput isn't supported".